A recruiting coordinator, Wei, reschedules interviews all day and wants a helper app that books, shifts and removes entries on Zoom calendars and sets up a separate calendar for each open role.

The matching permissions are Zoom's classic OAuth scopes `calendar:write` and `calendar:write:admin`. The Zoom plugin's classic scopes reference, in Anthropic's knowledge-work-plugins repository, associates each with the same 16 APIs. Six handle events: insert, quick add, import, update, move to another calendar, and delete. Three handle calendars: create a new secondary calendar, update a calendar, and delete a calendar owned by a user. Three more insert, update and delete calendars in the user's own calendarList, and three create, update and delete ACL (access control list) rules. The last patches the authenticated user's calendar settings. Wei's tasks fall in the first two groups.